A help desk technician is following an old internal note that tells developers to clear finished coding conversations from the disk-usage screen in Claude Desktop on third-party (3P). A backend developer writes back that the option isn't there and that only worktrees can be removed.

The note describes earlier behavior of the **Storage** window, which shows how much disk space Claude uses on the device. Before Claude Desktop 6.28899.2, users could also use the window to delete inactive Code sessions and their conversations. On 6.28899.2 or later, the user selects Code sessions in a list and the app removes their Git worktrees, including files that Git ignores, while the sessions and their conversations stay.

A developer who wants a Code session gone can still delete it directly, for example from the sidebar. The technician updates the note with the version number and that route.